**Limits and notifications for tenant administrator changes in Claude for Government**

Tenant administrator changes in Claude for Government received two additions in release 2026.11.19.1. The first was a set of limits on how often tenant administrators can be added or removed. Past a limit, nothing changes, and the tenant portal's **Admins** page says when to try again. The second was an email that informs a tenant's administrators whenever one of them adds or removes a tenant administrator.